Below roughly 10K tokens of tool schemas, adding tool search with `defer_loading` to a Claude API application is overhead, because the search step does not pay for itself. Other ways of shrinking input have limits of the same kind, so none of them is applied unconditionally. Such a limit is a skip-when condition, and one is attached to every technique of progressive disclosure, the approach of sending the model what the task needs and letting it fetch the rest.